**Patterns in one place, path names in another**

Someone looking for orchestration patterns in the Zoom plugin's rest-api skill (anthropics/knowledge-work-plugins) should open the `examples/` folder, keeping in mind that its contents are not canonical for path names. When the task is to discover a Zoom Phone endpoint or take inventory of what the API offers, the file intended for that job is the Phone reference, `skills/rest-api/references/phone.md`.